`handleCRC` is the function that passes Zoom's CRC (Challenge-Response Check) validation in the Zoom plugin's webhook server example, part of Anthropic's knowledge-work-plugins repository. It takes `plainToken` from the request payload, hashes it with HMAC-SHA256 keyed by the webhook secret token, and encodes the result as hex. The reply has status 200 and JSON containing both `plainToken` and `encryptedToken`.

```javascript
const { plainToken } = req.body.payload;

const encryptedToken = crypto
  .createHmac('sha256', WEBHOOK_SECRET_TOKEN)
  .update(plainToken)
  .digest('hex');

res.status(200).json({
  plainToken,
  encryptedToken
});
```